**Q: Why not just give my commerce agent a "save this fact" tool? Seems like the simplest thing.**

Anthropic's September 2026 guide to effective commerce agents calls this the obvious alternative and argues it is the wrong one when latency matters. Every save becomes a tool call inside a turn the user is waiting on. Unless the entire memory store is already in context, the agent also has to read before saving so it can update or dedupe, and that read is a round of its own. There is a quality cost too: the tool puts one more decision in front of the agent on every turn, and in Anthropic's evals that competition for attention showed up as missed memories. The guide recommends a separate asynchronous extractor instead.